**Worked example: replaying exported chat logs through the Messages API**

A furniture shop wants Claude to summarize old support chats. One exported chat has this order of speakers:

```text
assistant  (shop's greeting)
user       (customer describes a wobbly table)
user       (customer adds the order number)
assistant  (agent replies)
```

**Step 1: leave the order alone.** The log opens with an `assistant` turn and contains two `user` turns in a row. Both have been acceptable since October 8, 2024, when the Claude Messages API loosened its ordering rules. Consecutive messages with the same role began to be combined into a single message instead of causing an error, and the first input message no longer had to come from `user`. The two customer lines therefore reach Claude as one message.

**Step 2: measure before sending.** Chats vary widely in length. Token counting, added on November 1, 2024, reports the total number of tokens in a Message before it goes to Claude, so the script can size each chat in advance.

**Step 3: pace against the right limit.** Summarizing sends long inputs and gets short outputs. That asymmetry is relevant because, on November 20, 2024, the Messages API's tokens per minute limit was replaced by two: input tokens per minute and output tokens per minute. The counts from step 2 help the script pace its input side.

**Step 4: check what the job consumed.** If the script runs under its own API key, its share is easy to isolate. On December 4, 2024, the Usage and Cost pages of the Developer Console gained grouping by API key, and the API keys page gained **Last used at** and **Cost** columns plus sorting by any column.